**Q: One of my agent team teammates in Claude Code keeps quitting before the work is finished. Can I push it back to work automatically and tell it why?**

Yes, with a `TeammateIdle` hook. That event runs when an agent team teammate is about to go idle after finishing its turn, and the hook has two ways to keep the teammate going.

The first is to exit with code 2. Whatever your script wrote to stderr reaches the teammate as feedback, and it continues working. The second is to return JSON, in which case the teammate receives the `reason` text:

```json
{"decision": "block", "reason": "Lint checks are failing. Fix them before stopping."}
```

Either block is overridden if another of your `TeammateIdle` hooks returns `{"continue": false, "stopReason": "..."}`, which sends the teammate idle.